**`sudo rm data/tunnel-domain` on the first MCP tunnel host**

This command removes the domain that setup stored on a Docker Compose install of a Claude Enterprise MCP tunnel. Run it in the first host's deployment directory when correcting a domain or ID with a setup-issued server certificate, unless only an added host is wrong.

```bash
sudo rm data/tunnel-domain
```

Setup must follow immediately. If you have no setup token for the correct tunnel, the whole setup command is:

```bash
docker compose run --rm -T setup
```